After waiting without a response from Anthropic support about a Claude or Console problem, the right move is to write again in the thread that already exists. A follow-up sent there, by email or through the support messenger, returns the request to the queue and preserves everything said so far. Filing a fresh request tends to delay things, since the duplicate must be triaged again. This is the reason for keeping a single conversation for each issue.